PASS, PASS WITH WARNINGS and FAIL are the three overall statuses that a Claude Agent SDK application can receive after a verification run. The status does not arrive alone, since it is accompanied by specific recommendations that point to the official SDK documentation. Both come from the verification agents, the application-checking agents included in the Agent SDK Dev plugin on the Claude plugin marketplace.